**Updating tool versions and prompts is only half the job**

New tool versions, revised prompts, stop reason handling, tolerance for trailing newlines and a new model ID don't add up to a complete migration from an older Haiku model. Those items are the second stage. The first stage is the full set of changes that Claude Haiku 4.5 code needs, such as ending `messages` with a user turn and dropping sampling parameters. Both stages, in that order, apply when Messages API code moves from Claude Haiku 3 or Claude Haiku 3.5 to Claude Haiku 5.5.